To let exactly one SPIFFE workload reach the Claude API through a Workload Identity Federation rule, write out its complete SPIFFE ID, such as `spiffe://prod.example.com/ns/inference/sa/worker`, and leave off any trailing `*`. A wildcard directly after the trust domain, as in `spiffe://prod.example.com/*`, has the opposite effect and covers all workloads there. Either value goes in `subject_prefix`, inside the rule's `match` block, which should stay as tight as the situation allows.